A GoHighLevel user who wants to handle CRM work from inside Claude can find a plugin for it in the Claude marketplace. The tasks it covers are contacts, conversations, SMS messages, appointments and pipelines, along with the workflows that are supported. Claude reaches the GoHighLevel CRM for these tasks through MakeBox MCP. The plugin that provides this link is called MakeBox for GoHighLevel.